**Shell writes to the Anthropic profile store or host credentials file**

Two files, the Anthropic profile store and the host credentials file, are refused outright by Claude Code's file tools. Since version 2.1.287, a shell write to either one produces a permission prompt even when a broad approval would otherwise let the command through. The approvals affected are allowing hooks and allow rules that cover the whole `Bash` tool.